The skill-development skill, at version 0.1.0, is one of seven skills in the plugin-dev toolkit, which lives in Anthropic's GitHub repository anthropics/claude-plugins-official. It gives guidance for creating effective skills for Claude Code plugins. According to its description, it should be used when the user wants to "create a skill", "add a skill to plugin", "write a new skill", "improve skill description" or "organize skill content". The description also covers users who need guidance on skill structure, progressive disclosure (loading a skill's content into context in stages) or skill development best practices.